The duties of a self-hosted sandbox worker on Claude Models on Google Cloud (Anthropic managed) cross several resources, so its IAM access must too. Polling, acknowledging, heartbeats, stopping and updating work items rely on `environments.processWork`. To run a session the worker additionally downloads the agent's skills (`skills.get`), reads the session and its events (`sessions.get`) and returns tool results (`sessions.update`), and those three are examples rather than a full list. Two predefined roles spare the developer from assembling the set: `roles/claude.user` and `roles/claude.admin` each include everything the worker needs.